**Q: Apply Changes vs. Export in Claude Desktop's config window. Which one messes with my own machine?**

**Apply Changes** is the one that affects your machine. It writes the configuration to your own Claude settings and relaunches Claude Desktop, which lets you test the setup on your admin workstation. **Export** saves the configuration in a format that you choose, ready for deployment to a fleet, and it leaves your local settings untouched. The usual sequence in the window (opened through **Developer → Configure Third-Party Inference…**) is to click **Apply Changes**, confirm that the configuration works, and then click **Export** to produce the file for your MDM.